# Timeline: the seventh and eighth contracts in Claude for Manufacturing

The Claude for Manufacturing plugin, in the GitHub repository anthropics/claude-plugins-official, defines the data passed between its skills in handoff contracts under `shared/contracts/`. The contracts README records how the set developed.

**Before either side was built.** Every contract was deliberately written ahead of the skills it joins. The README's reasoning is that a handoff defined after both sides are built leaves one of them wrong. The files also stand apart from both skills, since a producer-owned contract slides toward the producer's convenience and the consumer finds out in production.

**2026-10-13, the seventh contract.** `geometry-estimate.md` is emitted by the design step of `rfq-to-quote`, or by an estimator by hand, and is read by `quote-build` in Chain 1. It was the first contract emitted by a chain skill rather than an atomic one, because the design step that produces it belongs to Chain 1 itself. In the same chain, `quote-build` also reads `intake-form.md`, which comes from `customer-inquiry-intake`.

**2026-10-13, the eighth contract.** `supplier-bid.md` came with the supplier RFP loop. The `supplier-quote-request` skill emits each bid at ingest and emits the selection record when the buyer decides. That skill reads the contract again for comparison, and `quote-build` takes the awarded bid as an outside-processing line. The shape is the one requested by the mandated response format in `skills/supplier-quote-request/reference/bid-comparability.md`, so a bid that arrives off-format reveals exactly which fields it left out.

**Status stated in the README.** All twelve skills are built, and both sides of every listed contract exist.